**Getting more than 100 rows per page of grouped artifact data**

A grouped query to Get Artifact Activity (`/v1/organizations/analytics/artifacts` in the Claude API) returns at most 100 rows per page by default. A caller breaking results out per member with `group_by[]=user_id` can raise that to as many as 1000 rows, or lower it to as few as 1. The setting governs page size only for requests that use `group_by[]`, because ungrouped artifact-type results always come back complete. The parameter that controls it is `limit`.